In the single-agent-loop-kit's Baseline step, an existing end-to-end task-completion eval, meaning one that checks whether the request actually got done, is used as the main metric. A rubric that scores the final answer is also used, as a good starting point for answer quality. When Claude finds an end-to-end eval, the skill has it ask the person which eval counts as the main metric, and that choice is settled before any money is spent.